**How the journal-entry skill gathers data**

The `journal-entry` skill in Anthropic's finance plugin gathers data in one of two ways. If an ERP (enterprise resource planning system) or data warehouse is connected, Claude is told to pull the period's trial balance, subledger detail for the relevant accounts and prior period entries of the same type, and to identify current general ledger (GL) balances for affected accounts. If nothing is connected, Claude suggests connecting one, pasting trial balance data or uploading a spreadsheet. It asks for a trial balance or GL balances, subledger detail or supporting schedules, and optionally prior period entries.